A newly hired in-house lawyer at a logistics company has installed a set of employment law tools and wants them to know where the company's staff work before she asks about a single termination. The step she needs is the `cold-start-interview` skill, the setup step of the `employment-legal` plugin in the GitHub repository anthropics/claude-for-legal. It asks which states and countries have employees, reads seed documents (her handbook and three termination memos), and builds a jurisdiction-aware escalation table from her footprint and escalation rules. She starts it with:

```
/employment-legal:cold-start-interview
```

The skill is meant for a fresh install like hers. It also fits when the plugin's CLAUDE.md configuration file still has `[PLACEHOLDER]` markers, or when she wants to run it again with `--redo` or `--check-integrations`.